**The Documentation rule for Claude's code edits**

Documentation is one of four rules in Anthropic's anti-overengineering sample prompt, which targets the overengineering tendency of Claude Opus 4.5 and Claude Opus 4.6. It sets two limits, one on untouched code and one on comments in general:

```text
- Documentation: Don't add docstrings, comments, or type annotations to code you didn't
change. Only add comments where the logic isn't self-evident.
```

Comments remain allowed, but only where the logic would otherwise be unclear.